Two developers on a team write duplicate checks for Claude Managed Agents webhooks. One stores a value read from the HTTP request headers, and the other stores a value read from the JSON body. Their checks agree, because Anthropic puts the same per-event identifier in both places and repeats it each time the delivery is retried. The header is named `webhook-id`; the body field is the top-level `id`. An event whose body begins with the fields below arrives with `webhook-id` set to `whe_9d5c1f7e...` on the first attempt and on all later ones:

```json
{
  "type": "event",
  "id": "whe_9d5c1f7e..."
}
```